Writing a reference file for one area of business data, such as revenue, users or marketing, has a ready-made starting point in Anthropic's Data Analyst plugin. The plugin's data-context-extractor skill supplies a layout for documenting a domain's tables, metrics and query patterns. That layout is called the Domain Reference File Template, and its path within the anthropics/knowledge-work-plugins repository on GitHub is `data/skills/data-context-extractor/references/domain-template.md`.